The auto-compact window is what an administrator sets to make Claude Desktop sessions on an LLM gateway compact earlier, that is, summarize the conversation sooner and continue from the summary. One case that calls for it is a provider that serves a natively 1M model with only a 200K window, because requests past the limit that the provider accepts fail.